Install as app is a Claude Desktop feature that turns a Claude artifact into a desktop app on Mac or Windows. An artifact installed this way gets its own icon and its own window. Anthropic's Claude changelog announced the feature on November 24, 2026, under the title "Install Claude artifacts as apps," and described it as rolling out in beta at that time.